Rashida maintains a client application for the Model Context Protocol (MCP). She once belonged to a community where rule changes appeared overnight and nobody could later say who had agreed to them. She wants to know what protects MCP from both problems.

SEP-2085, created 2025-12-05 and Final, built two safeguards into its process for amending MCP governance. A minimum comment period of five days must pass before voting, so affected parties can review the proposal and give input first. The decision is then made by a recorded vote of Core Maintainers. That transparency ensures accountability and leaves a historical record of governance decisions.

The comment period addresses Rashida's overnight-change worry, and the recorded vote addresses the question of who agreed. SEP-2085 is itself a historical record of the accepted design, so changes made after finalization do not appear in it.